A pruned cell in the model × effort walk is a Claude model tier and effort pairing that the eval-driven cost search has set aside because of its projected cost. Being pruned on cost is a deferral and does not delete the cell. The decision rests on a projection, the tier's token prices times a measured token profile, and projections can change. If they recalibrate, the cell is re-admitted to the search.